**Q: A colleague told me that the webinar "Claude in Microsoft Foundry: Tool Integrations in Practice" actually builds an agent and doesn't only describe features. Is she right, and what does the agent do?**

She's right. The webinar includes a build of one agent that combines several tool integrations for Claude in Microsoft Foundry hosted on Azure. The agent uses tool search to pick the right tool. It also searches the web, pulls in a document, and calls an external tool through the MCP connector. Finally, it returns a result shaped with structured outputs. The session builds its workflows from scratch and covers the setup choices that matter most.